**Queued messages in the Claude Code VS Code extension**

A queued message is a prompt that you send from the prompt box while Claude is still working. Sending it at that moment is the whole procedure for queuing. The message keeps the editor selection you had when you sent it, so if lines 5 to 10 of a file were selected at send time, that is the selection the queued prompt carries.